A clicked option cannot say what a teacher wants altered, but a typed message can. For that reason, once a draft of the tiered lesson has been shown, the follow-up question goes out as ordinary chat text instead of a set of choices. The teacher either describes revisions or gives the go-ahead to create the materials. Claude makes any revisions to the chat draft and shows it again, as edits are quick at that stage. This handling comes from Step 4 of Anthropic's k12-lesson-differentiation skill.